Full paths are the right way to name files in the configuration of a local MCP server that Claude Desktop starts. The reason dates from 2026-12-01, when v18.19841.1 fixed the starting folder for those servers and for most desktop extensions: `/` on macOS, the home folder on Linux, `System32` for Windows MSIX installs, and Claude's program folder for other Windows installs. Servers supplied by an administrator were included in the change.